**My manager thinks Anthropic is saying we can point an AI at a task and walk away. Is that what the trends report argues?**

That reading is mistaken. Anthropic's 2026 Agentic Coding Trends Report argues that the transformation of software development by AI is fundamentally collaborative. It calls AI a constant collaborator and says that using it effectively takes thoughtful set-up and prompting, active supervision, validation, and human judgment, and that these matter especially for high-stakes work. The report backs this with Anthropic's Societal Impacts research, in which developers used AI in roughly 60% of their work but said they could "fully delegate" only 0-20% of tasks.